**Q: I dropped `protect-files.sh` into `.claude/hooks/`, but Claude Code ignores it on my Mac. What's missing?**

Probably one of two steps. First, register the script in `.claude/settings.json` as a `PreToolUse` hook, so it runs before any `Edit` or `Write` tool call:

```json
{
  "hooks": {
    "PreToolUse": [
      {
        "matcher": "Edit|Write",
        "hooks": [
          {
            "type": "command",
            "command": "\"$CLAUDE_PROJECT_DIR\"/.claude/hooks/protect-files.sh"
          }
        ]
      }
    ]
  }
}
```

Second, on macOS and Linux, Claude Code can run a hook script only if it is executable:

```bash
chmod +x .claude/hooks/protect-files.sh
```

If your script protects `.env`, test it by asking Claude to add a comment there. The edit should be blocked, though shell commands can still change the file.